A grants office built an agent to read funding applications. Most days a staff member asks about two or three, but at deadline several hundred arrive. The developer has enabled the agent to spread big jobs across many agents, yet nothing in its instructions says which jobs count as big.

In Claude Managed Agents (beta), that ability is dynamic workflows, controlled by the `workflows` setting. A workflow run handles work with many pieces, such as hundreds of documents. The setting only gives the agent the ability. A line in the agent's `system` prompt tells it when to use it, and workflows shouldn't be turned on without that line.

For this office, the line might read:

```
Start a workflow run when asked to review hundreds of applications at once.
```

On the `multiagent_20261001` type, `workflows` is enabled by default, so the line is needed even if the developer never set it.